A legal engineer is designing a Claude workflow for a long acquisition with a great many documents. He worries that one working memory will fill up, and he wants the step that touches the document system to have fewer tools than the rest. Subagents, helper agents that each run in their own context window with their own tool access, answer both concerns. According to Anthropic's guide for the legal industry, they keep long matters from overloading a single context window, and they let firms put tighter tool restrictions on the parts of a workflow that touch sensitive systems. To distribute his design, he can use a plugin, an installable package that can hold subagents alongside skills and connectors so that a practice area ships with the right helpers built in.